**What happens when disclosing AI use feels risky**

In a workplace where admitting AI use seems dangerous, two things follow: some people give up AI, and others keep using it without saying so. Either result is worse than open use. The sense of risk may come from colleagues' judgment, from policies that are unclear, or from worry that the work will be seen as less valuable. This is why a feeling of safety is the precondition for AI diligence statements, the written acknowledgments of what a tool such as Claude did, what the author did, and who is accountable.